Raising the spending limit for a session that is running right now cannot be done through the scheduled deployment that launched it. In the Claude Managed Agents beta, that session received its own copy of the cap at fire time, so the change belongs in a session update. The deployment-level setting governs only sessions fired after the edit. To raise the limit for both the current run and future ones, make two changes: update the running session, and update the deployment's `budget`.